A ticketing marketplace has a Python prototype that limits what each seating-chart agent may spend, and the team is now porting it to Go and Java services. The developers need the exact structure and the field names in each language.

In Claude Managed Agents (beta), the limit is the session's `budget` object, which has two fields. `type` is always `"limit"`. `max_list_cost` is the cap itself and holds `amount`, a string of whole US cents, and `currency`, an uppercase ISO-4217 code. `USD` is the only supported currency. The Python form of a $2 cap looks like this:

```python
budget={
    "type": "limit",
    "max_list_cost": {"amount": "200", "currency": "USD"},
}
```

Names shift by SDK. In C# and Go the field is `Budget`, and the cap is `MaxListCost`, with `Type`, `Amount` and `Currency` capitalized too. In Java and PHP the cap is `maxListCost`.